**Annotated console log: 500 survey summaries through a Message Batch**

This log comes from a Python script that submitted 500 requests to Claude's Message Batches API, the endpoint that runs Messages API requests asynchronously. The code that printed it uses the Anthropic Python SDK, with `client = anthropic.Anthropic()` and `message_batch` returned by the create call:

```python
while True:
    batch = client.messages.batches.retrieve(message_batch.id)
    if batch.processing_status == "ended":
        break
    print(f"processing: {batch.request_counts.processing}")
    time.sleep(60)

print(f"Succeeded: {batch.request_counts.succeeded}")
print(f"Errored: {batch.request_counts.errored}")

for result in client.messages.batches.results(message_batch.id):
    print(result.custom_id, result.result.type)
```

Sample output, shortened:

```
processing: 500
processing: 500
Succeeded: 497
Errored: 3
survey-12 succeeded
survey-88 errored
```

**The `processing` lines.** One line is printed per minute. Each pass calls `retrieve` again to refresh the status, and `request_counts.processing` reports how many requests are still being worked on. Most batches finish within 1 hour, and 24 hours is the upper limit, so a long run of these lines is possible.

**The totals.** These appear only after `processing_status` becomes `"ended"`, the value that signals a finished batch. A batch that has ended can still contain failures, as the three errored requests show.

**The per-request lines.** The first column is the `custom_id` that the script assigned at submission, which links the outcome to its survey. The second column is the result type. Besides `"succeeded"` (a message is available) and `"errored"` (a validation or server error), it can read `"canceled"` or `"expired"`, and an expired request has to be resubmitted.

The final loop can be run later if needed, because results remain available for 29 days from the batch's creation.